**Fable and Mythos support for structured outputs**

Fable and Mythos together contribute seven models to the supported list for structured outputs, the stable Claude Platform feature that shapes responses to a JSON schema. The Fable IDs are `claude-fable-5-2`, `claude-fable-5-1` and `claude-fable-5`. The Mythos IDs are `claude-mythos-5-2`, `claude-mythos-5-1`, `claude-mythos-5` and `claude-mythos-preview`, which makes three Fable models and four Mythos models.